# Worked example: one tool call run as a task under MCP proposal SEP-1686

SEP-1686 (Tasks, created 2025-10-20) is a Model Context Protocol proposal kept as a historical record of the experimental tasks feature in the `2025-11-25` specification. The draft specification moves tasks into the `io.modelcontextprotocol/tasks` extension (SEP-2663). In this example a client is the requestor, the party that sends the request, and a server is the receiver, the party that executes it.

**1. Augment the request.** The client generates an identifier and places this key in the `_meta` of its `tools/call` request:

```json
{
  "modelcontextprotocol.io/task": {
    "taskId": "786512e2-9e0d-44bd-8f29-789f320fe840",
    "keepAlive": 60000
  }
}
```

The `taskId` string is required. The optional `keepAlive` number asks the server to retain results for 60000 milliseconds after completion.

**2. Wait for the creation signal.** Once the server has created the task, it sends a notification whose params hold nothing except `_meta`:

```json
{
  "jsonrpc": "2.0",
  "method": "notifications/tasks/created",
  "params": {
    "_meta": {
      "modelcontextprotocol.io/related-task": {
        "taskId": "786512e2-9e0d-44bd-8f29-789f320fe840"
      }
    }
  }
}
```

From this point the client can poll without racing against a task that does not exist yet.

**3. Poll.** The client sends `tasks/get` with the `taskId`. The reply reports `taskId`, `status` and `keepAlive`, which is the actual retention in milliseconds or `null` for unlimited. It may add `pollFrequency`, a suggested interval in milliseconds, and `error`, a message used when the status is `failed`.

**4. Fetch.** When the status reads `completed`, the client sends `tasks/result` with the same `taskId`. Because the original request was `tools/call`, the answer has the `CallToolResult` structure, the same one an ordinary call without a task would have produced.